The Model Context Protocol (MCP), Skills and memory stores are three ways the Claude Platform extends and customizes what Claude can do. MCP is the open standard for AI integrations, and it connects Claude to a customer's tools and data. Skills, which are pre-built or customizable, teach Claude expertise, procedures and best practices. Memory stores let agents remember across sessions while the memory files stay on the customer's infrastructure.